The `name` field in an Agent Skill's `SKILL.md` frontmatter is limited to lowercase letters, numbers and hyphens. Values such as `managing-databases`, `testing-code` and `writing-documentation` follow the rule. A second restriction covers two reserved words, `anthropic` and `claude`, which a name cannot contain. As a result, `anthropic-helper` and `claude-tools` are ruled out even though every character in them is allowed.

```yaml
name: testing-code
```